Three to four sentences is the length to aim for when explaining a tool to Claude. In that space, state the tool's job, the situations that call for it, and the output it gives back. Parameters need detailed explanations as well. For tools built for Claude on Amazon Bedrock, all of this text goes in the descriptions of the tool's JSON Schema.